**`build-report-lite.mjs`: table, rows, links and a TSV**

`build-report-lite.mjs` is the lite report builder for `/claude-api hillclimb`, the claude-api skill's loop for improving a Claude app against an eval. Its report opens up results at two levels. A summary table covers the run, and per-case rows list the primary metric round by round, with links to each trace file (the recorded conversation for a case). The lite builder also writes `trajectory/scores.tsv`, a file that the full viewer, `build-report.mjs`, writes as well.